**On-time record over the last 14 departures**

The last 14 departures are the window used to measure a flight's punctuality in one Claude travel plugin, which also looks at how frequently that flight gets cancelled. Together the two measures make up the flight history check of LetsFG, the flight and hotel booking plugin in the Claude marketplace, as LetsFG describes it in its listing.